**Okay, I'm done playing with canned articles. How do I make the workshop's knowledge base search hit my own search endpoint?**

Keep the `@tool` decorator and signature as they are, and replace the body. In the Claude Agent SDK workshop (Python), the mock body loads `knowledge_base.json` with `_load(...)` and matches article titles. The real version makes an authenticated GET request with `httpx`, an HTTP client library:

```python
import httpx

@tool(
    "search_knowledge_base",
    "Search the internal knowledge base for articles matching a query.",
    {"query": str},
)
async def search_knowledge_base(args: dict) -> dict:
    query = args.get("query", "")
    async with httpx.AsyncClient() as client:
        resp = await client.get(
            "https://your-kb.example.com/api/search",
            params={"q": query},
            headers={"Authorization": f"Bearer {os.environ['KB_API_KEY']}"},
        )
        results = resp.json()
    return _text_result(format_results(results))
```

The URL is a placeholder for your own endpoint. As written, this body has no error handling, and an uncaught exception crashes the agent, so catch `httpx.HTTPError` and return an error message as text.